**Where Claude Code cloud sessions execute**

A Claude Code cloud session, by default, runs its shell commands and file edits inside an isolated virtual machine (VM) that Anthropic manages. The exception is a session that an organization routes to a self-hosted environment. Such a session runs on the organization's own infrastructure, and the deployment there becomes responsible for three things: isolation, network egress and git credentials.